Priya builds websites for small restaurants and relies on a coding agent for much of the front-end work. She keeps noticing that the code it hands back feels a few years behind, and she wants a way to keep it current with how the web is built today.

Modern Web Guidance, a plugin listed in the Claude marketplace, is made for this. Its stated purpose is to keep a coding agent up to date with the latest web best practices. It does so by embedding up-to-date web platform expertise directly into the agent's context, meaning the information the agent has available while it works. The plugin's listing says it is backed by the Google Chrome team. For Priya, that means current guidance sits in front of the agent while it writes her menus and booking pages.